**Service account archival and issuer archival share a rule**

Service account archival in the Claude API treats live federation rules the same way issuer archival does. In both cases, the archive request is rejected with HTTP 400 while a live federation rule, meaning one that has not been archived, stands in the way. For a service account, the blocking rules are those that still target it, and they must be archived or given another service account as their target beforehand.